Before a pilot, Sun-hee takes inventory of forty laptops at a market research agency. Some are Macs, some run Windows, and the Claude Desktop versions vary. She wants the security team's agent running in Claude Cowork's local sandbox and needs a checklist for which machines qualify.

The requirements for running an endpoint detection and response (EDR) sensor in the Claude Cowork virtual machine differ by platform. On macOS, a machine needs Claude Desktop 4.4212.0 or later. On Windows, it needs the `.msix` build of Claude Desktop, also 4.4212.0 or later, on Windows 10 or 11, with hardware virtualization and the Virtual Machine Platform feature both turned on.

Sun-hee therefore checks the version on each Mac, and the build type, app version, Windows version, and both virtualization settings on each PC. The integration is in beta for Team and Enterprise plans.